**Memo to a new engineer: where to spend prompt effort on Claude Fable 5.1 background jobs**

You may be tempted to write the agent a detailed procedure. Claude Fable 5.1 can run very long tasks with little direction on method, above all when the goal is clear. What helps on complex asynchronous work, meaning jobs that run while nobody is following along, is a nudge about when a turn may end.

Without that nudge, Claude Fable 5.1 sometimes says "Next, I'll …" and stops, or asks "Shall I apply this?" about a step the request already covered. In pair programming and other human-in-the-loop settings this rhythm is suitable, because someone is there to type "continue" or "go ahead." In an unattended job the same pause leaves part of the model's long-horizon capability unused.

Two system prompt blocks address this, and you should include both. One is headed "# Delivering work" and defines the user's request as the scope of the deliverable. The other, the autonomy block, begins:

```text
You are operating autonomously. The user is not watching in real time and cannot answer questions mid-task, so asking 'Want me to…?' or 'Shall I…?' will block the work.
```

Leave that opening word for word. Telling the model that the user is absent accounts for a large share of the block's effect. If our product has points where the agent must pause for a person's confirmation, name them in a new sentence placed after the opening instead of rewriting it.

Should the system prompt grow too long for both blocks, drop "Delivering work" and keep the autonomy block, which retains most of the benefit alone.